Slack and email delivery each need real setup before an agent can use them: an app, OAuth or webhook, along with a vault. For that reason the default is a mocked connector in the first version (v0) and the real one in v1, with the founder told about the drafts-only and `always_ask` guardrail. A founder who prefers immediate wiring gets it, once the latest connector docs have been pulled. This is the connector policy of launch-your-agent, Anthropic's Claude Code skill for building on Claude Managed Agents.